Alts-brief, a skill in Anthropic's Claude for Financial Advisors plugin, covers the alts sleeve specifically, meaning the part of a household's portfolio held in alternative investments. A full multi-asset-class drift review and rebalance prep belongs to a different skill, portfolio-rebalance-review, invoked as `/portfolio-rebalance-review`. Whenever the advisor wants the whole household picture rather than just alts, Claude is told to point to that skill in the brief.